**Which model surpassed Claude Instant 1.2 on speed and intelligence**

For anyone weighing an alternative to Claude Instant 1.2 in 2024, the differences that mattered were speed, performance, intelligence and being more up to date, along with vision capabilities. The model described as ahead on those counts, and as offering vision, was Claude 3 Haiku. The comparison is taken from Anthropic's Claude documentation as it stood when it supplied the knowledge base for the July 2, 2024 Claude Cookbook guide on retrieval augmented generation.